**Claude Tag memory in public channels**

Claude Tag memory in public channels changed according to the Claude Code 2.1.268 release notes (September 10, 2026). Each public channel began keeping its own notes, and Claude no longer recalled notes that it had saved in other public channels. Workspace notes were the exception to this separation: they stayed shared.